The "Fix" button on a Claude Security finding opens Claude Code to fix that specific vulnerability. For users without Claude Code in the cloud, the flow changes: they copy a prompt into their own Claude Code instead. Claude Security, which scans codebases for vulnerabilities and reports each one as a finding, is in beta on Enterprise plans.